The Claude Agent SDK and Claude Managed Agents have one thing in common: on either path, the developer does not write the agent loop, a job that the Messages API leaves to the developer. They differ in where the loop runs. With the Claude Agent SDK it runs in a process the developer operates, and with Claude Managed Agents it is hosted by Anthropic.